**Checklist: before you save a conversation that has async tool calls**

Run through this list when an application on the Claude Messages API stops work on a conversation, as on a user cancellation or a process shutdown, and may send it again later. An async call is one whose first `tool_result` had `status: "running"`.

- [ ] **Find calls whose latest result says `running`.** The API accepts a conversation in this state and never insists that a call end. The risk is on resumption, when Claude might wait for a result that never arrives.
- [ ] **Decide per call whether the real outcome can still be sent.** If it can, leave the call open. If it can't, stop the work in your code and end the call with a `failed` result.
- [ ] **Look for unanswered `tool_use` blocks in the last response.** Each needs its answer in the message that carries the `failed` result. The usual case is a held wait call, a call to the `wait` tool that the application left pending. Answer it with `A result arrived.`
- [ ] **Look for a server tool call or an MCP connector call with no result in that response.** Requests with server tools have their own async tool rules, which apply on top of the steps above.
- [ ] **Know when your loop stores responses.** Anthropic's example Python loop adds a response to `messages` only once all of its calls have results. An error during a hold then can't strand a call, and a held wait call is never in `messages` at exit, so it needs no answer. A loop that stores responses on arrival must handle the third item itself.